Before an Agent Skill from a Model Context Protocol (MCP) server reaches the model's context, a user should be able to see which server supplies it and read what it contains. Both are recommended (SHOULD) behavior for the host application. Requiring the user's approval before loading, for each skill or for each server, is optional (MAY). The MCP Skills Extension, SEP-2640, which was created on 2026-04-23 and has Final status, groups these points under provenance and inspection.